**My Claude Platform on AWS workspace is in `us-west-2`, so the model runs there too, doesn't it?**

That doesn't follow. A workspace's AWS region settles two things: the gateway endpoint you send requests to, and the scope of AWS-side resources, namely IAM, CloudTrail, and billing. The location of model inference isn't fixed by it.

Inference location has its own controls. Set `inference_geo` on each request, which is supported on Claude 4.6 and later models, or configure `default_inference_geo` for the workspace. With neither in place, requests use `global`, where inference may go to any Anthropic-operated data center in the world. Choosing the US geography keeps inference in US data centers at a 1.1x pricing multiplier.